**How to read a null in the claude-for-manufacturing Quality Register**

Rows in the Quality Register of Anthropic's claude-for-manufacturing plugin often contain nulls by design. The quality register record contract divides the writing between two skills: `ncr-writeup` supplies the NCR (nonconformance report) fields and the status, and `root-cause-capa` supplies the investigation fields when it drafts the 8D. Whatever a skill does not know yet stays null, and the page displays *not yet*. Several fields give null a more specific meaning.

**If `escape_clock` is null,** check `escape_clock_unknown`. The clock holds the NCR's `notification_deadline`, and it is null in two cases: there was no escape, or the contractual window is unknown. `escape_clock_unknown` is true when parts reached a customer and no window could be computed.

**If `owner` is null,** read it as *unassigned*. The field holds only the person named as owner in the run and is never guessed.

**If `due_date` is null,** read it as *no due date*, never as overdue. When set, it is the next committed date: first the escape clock, then an 8D due date stated by the customer.

**If `previous_fix_held` is null,** do not treat it as true. Null means either no prior record or no searchable history. For context, `prior_ncr_refs` comes from the NCR's `related_records`, and `recurrence` repeats the NCR's value unchanged.

**If `supplier_caused` is null,** the matter has not been investigated. The field becomes true only when the supplier-caused flag was raised, and the supplier signal itself lives on the Supply Chain page.